Listing the memories in one store looks like a list operation, but Claude Platform on AWS authorizes it with a get action. `GET /v1/memory_stores/{id}/memories` and `GET /v1/memory_stores/{id}/memory_versions` require `aws-external-anthropic:GetMemoryStore` in AWS IAM. So do fetching one memory (`/memories/{id}`), fetching one version (`/memory_versions/{id}`) and reading the store at `GET /v1/memory_stores/{id}`. Only the top-level listing of stores, `GET /v1/memory_stores`, falls under `aws-external-anthropic:ListMemoryStores`.